**Campfire's Adoption of Claude, Stage by Stage**

Anthropic's case study of the accounting software provider Campfire traces a path from a problem in accounting software to plans beyond the finance team.

**The starting problem.** Rule-based automation in traditional accounting software had reached its limits, according to the case study. Campfire ranked its AI projects by usage data and by time spent in its software, and it aimed for faster monthly closes that still preserved accuracy and auditability.

**Model evaluation.** After comparing multiple AI models, Campfire picked Claude. It had outperformed in Campfire's internal benchmarks, Anthropic offered technical support and implementation blueprints that sped up product development, and Anthropic's established trust in the industry was essential for security-conscious accounting and finance customers.

**Deployment.** Engineers under CTO Paul Nichols drew on Claude's financial "recipes" API framework to deploy rapidly. With it, Campfire could shape its roadmap around saving the most time for the largest number of customers. CEO and Founder John Glasgow said the team "found a lot of value in Anthropic's 'cookbook' to build AI into our product."

**Planned expansion.** At the time of the case study, the roadmap included plans to bring Ember AI, Campfire's Claude-powered chat interface, to heads of non-finance departments such as sales, engineering, and marketing. Integrations with platforms like Slack were to be the route, made possible by Ember's conversational interface.

**The long-term aim.** "Our ultimate goal is to elevate the accounting profession," Glasgow said. Campfire intends to automate routine and repetitive work so that accountants shift from number-crunchers to strategic advisors focused on business growth and high-impact financial decisions.